# Design note: one collector between Claude Desktop on 3P and two backends

**Situation.** A team wants logs from Claude Desktop on third-party (3P) in its SIEM platform and metrics in a separate system. The SIEM accepts only its own HTTP ingestion format.

**Design.** The team runs one OpenTelemetry Collector and sets `otlpEndpoint` to that collector's address. The collector forwards logs to the SIEM and metrics to the other system.

**Why the devices can't post to the SIEM directly.** The telemetry export needs a receiver that speaks the OpenTelemetry protocol (OTLP) over HTTP, in protobuf as well as JSON. An OpenTelemetry Collector meets this requirement by default, and it can pass the data on to a platform that accepts only its own format.

**Why the split happens in the collector.** Once `otlpEndpoint` is set, Claude Desktop sends every signal to that single address. Claude Code has per-signal endpoint variables, namely `OTEL_EXPORTER_OTLP_LOGS_ENDPOINT`, `OTEL_EXPORTER_OTLP_METRICS_ENDPOINT`, and `OTEL_EXPORTER_OTLP_TRACES_ENDPOINT`. Sessions in the Claude and Code tabs ignore them in Claude Code's own settings on the device, and this includes managed settings.

**Certificate.** The team chose an `https://` endpoint. Each device connects to the collector on its own, so the collector's TLS certificate must be one that the operating system on those devices trusts.

**Authentication.** The team sets `otlpAuthMode` to `inference-credential`, which makes the app send each user's own inference bearer token to the collector. That mode suits only a collector that the organization operates, as the team does here. If the endpoint ever moves to a receiver that someone else runs, this setting no longer fits.